**Q: I imported my old chats into Claude Desktop and tried to reply in one, but a box popped up asking if I want to resume. Did something go wrong?**

Nothing went wrong. In Claude Desktop connected to Claude for Government, the first message you send in an imported conversation brings up a prompt titled **Resume imported session?** Click **Trust and resume** and the conversation continues. You'll see this for chats copied from Claude for Government Web (the web app) and for chats brought over in a zip file exported from Claude Desktop on another computer. The confirmation applies per conversation: each imported chat asks the first time you continue it, so expect the prompt again when you pick up a different one.